**`Edit`, `Read`, and `WebFetch` rules in the Claude Code sandbox**

`Edit`, `Read`, and `WebFetch(domain:...)` permission rules in Claude Code settings also feed the sandbox's lists. `Edit` allow rules are added to `allowWrite` and `Edit` deny rules to `denyWrite`. `Read` deny rules are added to `denyRead`. Allow and deny rules of the form `WebFetch(domain:...)` are added to the sandbox's `network` domain lists. The `allowWrite`, `denyWrite`, and `denyRead` arrays belong to `sandbox.filesystem`, which sets the paths sandboxed commands can use.